**What is the xml-reference.md file in the Pitch Agent's pitch-deck skill for?**

It is the "PowerPoint XML Reference" of the pitch-deck skill, found at `plugins/agent-plugins/pitch-agent/skills/pitch-deck/reference/xml-reference.md` in Anthropic's GitHub repository anthropics/financial-services. The file collects XML patterns for editing PowerPoint programmatically when working directly with the OOXML format. Its scope is deliberately narrow. In its own words, the patterns are for "reference and targeted modifications", not wholesale element construction. In practice you consult them to understand or adjust an element that already exists, and you leave the creation of tables, text boxes, images and most shapes to the python-pptx library.